Priya builds back-office automation for a freight company. Her service already lets Claude look up shipment rows through a database function, and now her manager wants Claude to click through an old carrier website. She assumes this means learning a completely different programming model.

The feature she needs is Claude's computer use, and it works exactly like the regular tool use she already knows, on the same foundation. In tool use, Claude asks the developer's server to run a function and receives the result. Computer use keeps that pattern and changes only what the tool does. Instead of calling a weather API or a database function, Claude makes requests to control a computer interface, such as mouse clicks and keyboard input. Priya's server still receives each request, carries it out and sends the result back.